Which tracking method stays usable no matter what Claude plan developers sign in to Claude Code with? The Claude Code Analytics API omits subscription usage, so it is out. Without a Claude Enterprise organization, the Claude Enterprise Analytics API is unavailable. Without a Team or Enterprise plan, so is the claude.ai Analytics dashboard. That leaves one of the three alternatives working on every plan, Pro and Max included: OpenTelemetry export.